**Q: I keep repeating the same bold and color options all over my `docx` library script. Can I define a look once and reuse it?**

Yes, with custom styles, which the docx-js.md tutorial in Anthropic's Resume Generator demo recommends over inline formatting for consistency. Custom styles use IDs of your own. Paragraph styles go in `styles.paragraphStyles`, and character styles go in `styles.characterStyles`:

```javascript
paragraphStyles: [
  { id: "myStyle", name: "My Style", basedOn: "Normal",
    run: { size: 28, bold: true, color: "000000" },
    paragraph: { spacing: { after: 120 }, alignment: AlignmentType.CENTER } }
],
characterStyles: [{ id: "myCharStyle", name: "My Char Style",
  run: { color: "FF0000", bold: true, underline: { type: UnderlineType.SINGLE } } }]
```

Apply each by ID through the `style` option, on a `Paragraph` for a paragraph style and on a `TextRun` for a character style:

```javascript
new Paragraph({ style: "myStyle", children: [new TextRun("Custom paragraph style")] })
new TextRun({ text: "custom char style", style: "myCharStyle" })
```